**Worked example: matching a reporting request to CorralData's tools**

Suppose an analyst has added CorralData, a connector from the Claude marketplace that lets Claude query data, build dashboards, and manage boards and data apps without leaving the conversation. The analyst asks for a new widget showing billing totals. The sequence below is one illustration, inferred from the tool names, and is not a prescribed order.

**Step 1: Find the data.** Seven tools in the CorralData connector concern schemas (the organization of tables in a database) and the tables themselves. `list_schemas`, `list_tables` and `search_tables` fit the job of locating a billing table. `describe_table` and its plural form `describe_tables` fit the job of inspecting what was found. The remaining two, `get_relationships` and `get_column_values`, are named for relationships in the data and for the values held in a column.

**Step 2: Prepare and test the query.** Four tools deal with SQL, the database query language, and with queries generally: `get_query_context`, `lint_sql`, `execute_sql` and `validate_widget_query`. Linting means checking code for problems, so `lint_sql` suits a draft query, while `execute_sql` is the one named for running it. Because the result is meant for a widget, `validate_widget_query` is relevant as well.

**Step 3: Add the widget.** The connector's widget tools are `list_widgets`, `get_widget`, `create_widget`, `update_widget` and `bulk_update_widgets`. A new widget points to `create_widget`. If the analyst later wanted a change to that one widget, `update_widget` would match, and a change across many widgets would match `bulk_update_widgets`.